Outside counsel calls a software company's head of litigation: the other side has proposed a figure to end a licensing suit. She wants to record the offer and isn't sure whether an offer alone should change how the case is classified. The `/matter-update` skill in Anthropic's litigation-legal plugin (anthropics/claude-for-legal on GitHub) treats a settlement offer, made or received, as a strategy event, which always triggers a check of the matter's `materiality` classification. Its prompt gives the test:

> "Settlement activity often triggers materiality reclassification. Current: `[current]`. If the offer, counter, or acceptance moves exposure or shifts from contested to probable-and-estimable, reclassify."

She therefore has two things to weigh: whether her exposure moved, and whether the matter went from contested to probable-and-estimable. If either happened, the prompt says to reclassify. She gives the answer herself.